**Our autocomplete feature never needed reasoning. What keeps it light on Claude Haiku 5.5?**

*It ran on Claude Haiku 4.5 with no thinking at all, and I'd rather not pay for long deliberation on trivial inputs. Do I set a very small `budget_tokens`?*

No, a request with `thinking: {"type": "enabled", "budget_tokens": N}` gets a 400 error on Claude Haiku 5.5. The control there is effort, which you set in `output_config.effort`:

```json
"thinking": { "type": "adaptive" },
"output_config": { "effort": "medium" }
```

That fragment shows where the setting lives. For a workload like yours, which ran without thinking, choose a lower effort level. The same advice covers workloads that used a small budget to save tokens. At a lower level, Claude Haiku 5.5 thinks less, and on simpler requests it can skip thinking entirely.